The owner of a robotics team's shared server turned on the sandbox in that machine's Claude Code managed settings. One day it failed to start, Claude Desktop reported it, and an engineer kept working over SSH with shell commands unconfined. The owner would prefer a hard stop.

Continuing is the normal outcome. Where the Claude Desktop policy has no sandbox, Claude Desktop 4.16336.0 or later reports a sandbox that the host's managed settings turn on but that isn't running. After that report the session goes on, and shell commands run outside the sandbox.

The setting that changes this is `sandbox.failIfUnavailable`. When the owner sets it to `true` in the host's managed settings, Claude Code doesn't start in that situation. The key belongs on the host, in the same Claude Code managed settings that turn the sandbox on.